# Worked example: load-testing an ad-hoc server with mcpdo

A developer wants to load-test the `search` tool of an HTTP server that is not in the catalog, using DPoP-bound tokens. The tool for the job is `mcpdo`, the experimental MCP Inspector client whose daemon holds named connections.

**Connect.**

```bash
mcpdo connect @api https://example.com/mcp --dpop
```

`@api` names the connection. `--dpop` sender-constrains this connection's tokens under RFC 9449. A catalog entry could achieve that with `oauth.dpop: true`, but for an ad-hoc URL the flag is the sole option. DPoP also applies under enterprise-managed authorization.

**Try one call.**

```bash
mcpdo @api tools/call search query:=mcp --plain
```

`@api` has to sit ahead of the subcommand. `--plain` is a global flag, along with `--format`, `--connection` / `--conn`, `--catalog` / `--config` and `--stored-auth-only`, and these may appear before or after the subcommand as long as they precede any `--`. If the result contains `␛`, the server sent an ESC character and `mcpdo` replaced it with a visible stand-in, as it does for control characters in results, elicitation prompts and daemon errors. With `--format json` they arrive as `\uXXXX` escapes, leaving parsed values intact.

**Run the load.**

```bash
mcpdo @api tools/call search query:=mcp --load --load-concurrency 20 --load-duration 30
```

Twenty calls stay in flight for 30 seconds. Flags, defaults, thresholds and summary fields match the load mode of `mcp-inspector --cli`. Because the daemon executes the run, another command sent to `@api` during it waits until the run ends. Pressing Ctrl+C cancels the in-flight calls and produces no summary, so the developer lets the 30 seconds elapse.